`messages.create()` is the method to call when a Claude API structured-output request also uses server tools. The Python and TypeScript helper `messages.parse()` reads the first `text` block of the response, but the JSON is to be read from the last one. With `messages.create()`, the schema goes in `output_config.format`, and the caller picks the block after confirming that `stop_reason` is `end_turn`.

```python
if response.stop_reason == "end_turn":
    last_text = [b for b in response.content if b.type == "text"][-1]
```